**I'm an Owner adding our GitHub plugin repo in claude.ai, and the dialog wants a "Default access." What am I deciding here?**

That choice sets the starting availability of the plugins in the marketplace you're adding. A marketplace is the repository that lists your organization's plugins, and when you sync one from github.com through **Organization settings**, its plugins begin with whatever **Default access** you pick.

You choose it near the end of the **Sync from GitHub** dialog, after selecting the repository and checking **Sync automatically**, and just before **Create**. Members then see the plugins, with the availability you set, under **Customize > Plugins**, or under **Plugins** if their sidebar uses that name.